A developer at a landscaping company inherits a quoting bot whose lockfile hasn't changed in a long time. The owner now wants to approve any discount before the bot applies it, and the developer plans to adopt Anthropic's reference custom tool loop for Claude Managed Agents in TypeScript.

That loop answers calls to tools in the client's own code and handles calls that pause for approval. It has a version floor: `@anthropic-ai/sdk` 1.19.0 or later. Version 1.19.0 is the first with permission policies on custom tools, the feature that lets the discount call wait for the owner's decision.

The first step is therefore to check which version the project resolves, and to upgrade if it is below 1.19.0. The package installs with:

```bash
npm install @anthropic-ai/sdk
```

After confirming that the installed version is at least 1.19.0, the developer can add the loop and write its `callTool` and `approvedByUser` functions.